**`session.files_synced` versus an idle session**

`session.files_synced` is the event that confirms a self-hosted Claude Managed Agents server has finished copying the outputs of a turn. It is separate from the session going idle, which can happen before those outputs are stored. Three conditions apply. The event is in preview and subject to change. It requires `self-hosted-files-2026-12-09` in the `anthropic-beta` header. And a turn that changed no outputs never produces it.